Time to finish measures one Claude API response from request to completion, and some people label it TTLT. An agent built on the Claude API makes a series of calls in a loop, so the duration of any single response is only part of the picture. For an agent, the wait that matters is the whole task: all of the calls in the loop added to everything that happens between them.